`client.beta.environments.work.poller()` in the TypeScript SDK drains the work queue of a Claude Managed Agents self-hosted environment once `client.beta.webhooks.unwrap(body, {headers})` has verified the webhook. Its options are camelCase, and `blockMs: null` makes it non-blocking. Each item it claims goes to `handleItem`, along with the item's secret, which sessions with memory stores require.

```typescript
client.beta.environments.work.poller({
  environmentId, environmentKey,
  blockMs: null, reclaimOlderThanMs: 2000,
  drain: true, autoStop: false,
});

// for each claimed work item:
client.beta.environments.work.worker({ workdir }).handleItem({
  workId, environmentId, sessionId, environmentKey,
  workSecret: work.secret,
});
```